**Logging token figures for a compacted Claude Opus 5.6 conversation**

A Python service might log, after each turn, what its conversation counts now alongside what it counted originally. When the conversation uses threshold compaction (automatic summarization on the Claude API, in beta), one request returns both numbers and triggers no new summary. That request names the model, sends the messages, includes the beta header `compact-2026-01-12` and lists a `compact_20260112` edit. The SDK method is `client.beta.messages.count_tokens`.

```python
client = anthropic.Anthropic()
messages = [{"role": "user", "content": "Help me build a website"}]
count_response = client.beta.messages.count_tokens(
    betas=["compact-2026-01-12"],
    model="claude-opus-5-6",
    messages=messages,
    context_management={"edits": [{"type": "compact_20260112"}]},
)

print(f"Current tokens: {count_response.input_tokens}")
print(f"Original tokens: {count_response.context_management.original_input_tokens}")
```